The create-viz skill, which belongs to the Data Analyst plugin in Anthropic's knowledge-work-plugins repository, asks Claude to format numbers on charts appropriately. Comments in its code template give three rules. Percentages appear as '45.2%' and not '0.452'. Currency appears as '$1.2M' and not '1200000'. Large numbers appear as '2.3K' or '1.5M' and not '2300' or '1500000'.